The 90-day pilot roadmap in Anthropic's Enterprise AI Transformation Guide for Life Sciences asks teams to set success metrics before launch, during the first 30 days. Teams agree on the adoption, efficiency, quality and satisfaction measures that they will track weekly, and they capture a baseline so improvement is measurable. In the same period they put guardrails in writing by documenting access controls, review requirements and escalation paths, which lets compliance and quality teams sign off before the first user logs in.